# Design note: a per-user audit trail from a TypeScript Claude Agent SDK deployment

**Problem.** One deployment runs agents for many end users. The Claude Code CLI, which the Claude Agent SDK launches as a child process, derives the identity attributes on each OpenTelemetry event from the credential it calls Anthropic with. Those attributes therefore point to the service credential, not to the end user on whose behalf the agent acted.

**Identity.** Options are built per `query()` call from `request`, the web framework's incoming request object:

```typescript
const options = {
  env: {
    ...process.env,
    // ... exporter configuration ...
    OTEL_RESOURCE_ATTRIBUTES: `enduser.id=${encodeURIComponent(request.userId)},tenant.id=${encodeURIComponent(request.tenantId)}`,
  },
};
```

**Events.** The audit trail can be forwarded to a Security Information and Event Management (SIEM) platform. Its events arrive as log records whose names start with `claude_code.`.

| Log record | Covers |
| - | - |
| `claude_code.tool_decision`, `claude_code.tool_result` | Tool calls that were allowed or denied, and their results |
| `claude_code.mcp_server_connection` | MCP server connections and failures to connect |
| `claude_code.permission_mode_changed` | Changes from `setPermissionMode()` (`set_permission_mode()` in Python) |

**Known gap.** The tool events leave out some refused calls, so the trail is not a complete list of refusals.

**Optional detail.** `OTEL_LOG_TOOL_DETAILS=1` would put tool input arguments, such as file paths, shell commands, and search patterns, on `claude_code.tool_result`. When the auto mode classifier blocks a call, the policy or built-in rule it named would appear as `classifier_category` on `claude_code.tool_decision`. Cost and token metrics would also gain real agent, skill, plugin, and MCP server names. The variable stays unset unless the observability pipeline is approved to store that data.